**Three small fixes for a native Zoom Video SDK app on Windows**

Protecting a global pointer with a mutex (or making it thread-local), replacing a fixed `Sleep(100)` after initialization with a callback-based readiness check, and adding cleanup in `WM_DESTROY` are three recommendations from a production quality review in the Zoom plugin of Anthropic's knowledge-work-plugins repository. Each answers a problem the review rated low severity: the pointer lacked thread safety, the delay was arbitrary, and no `WM_DESTROY` handler existed. All three findings, published in "UI Integration Guide for Zoom Video SDK Windows", concern the Win32 sample, ZoomVideoSDK.Win32.